**What deleting a Plugin does in the Claude Plugins API**

Claude Enterprise organizations can manage their Plugins over HTTP through the Plugins API. That API is limited to Claude Enterprise: Claude Platform (Claude Console) organizations cannot use it, and neither can organizations that have HIPAA readiness enabled. Among its methods is Delete Plugin, `DELETE /v1/organizations/plugins/{plugin_id}`.

The deletion is permanent. A single request removes the Plugin together with every version it holds, and the result is identical to an administrator deleting the same Plugin in claude.ai.

Ownership does not restrict which Plugins the endpoint can reach. A Plugin may belong to the organization itself or to an individual member, and Delete Plugin works on both kinds, even when the member who owns the Plugin has already left the organization. Ownership does change what disappears along with the Plugin:

- **Organization-owned Plugin.** Its installation settings are deleted with it.
- **Member-owned Plugin.** Its shares are withdrawn, and the owner no longer has it.

This reach matters most for automation. Suppose a team publishes Plugins from a build pipeline and later finds a Plugin that the pipeline has no record of creating. The missing record says nothing about whether the Plugin is wanted, because a member or an administrator might have added it by hand in claude.ai. A Plugin should therefore not be deleted merely because the pipeline did not create it. If that unknown Plugin belonged to a member, deleting it would take it away from its owner, withdraw its shares and remove all of its versions in one step.